Weeks ago, Carmen, a restaurant group's purchasing manager, told Claude in Slack to remember her permission for using her email. Now she wants to check each answer before it posts, but the prompt no longer appears, so she has nowhere to click.

Claude Tag keeps the saved answer for personal connectors, the tools on her own claude.ai account, in the Claude app in Slack. Carmen opens that app and selects its **Home** tab, which offers three settings: **Auto mode**, **Ask every time** and **Allow with review**.

She picks **Allow with review**, so Claude shows her every result to approve before it posts to the channel. Had she wanted the original state back, she would pick **Ask every time**, which is the setting before any choice is saved.